Auditing a cash estimate means seeing which transactions produced it. So that an owner can do this in one place, each 30-, 60- or 90-day row in the forecast table expands into inline sub-rows of individual transactions: green for inflows, red for outflows. The confidence bands appear in the same table. This is the layout of the Summary sheet in the XLSX workbook that Anthropic's small-business plugin generates through its cash-flow-snapshot skill.